Remote Control in Claude Code 2.1.234 (August 17, 2026) gained better syncing with its connected clients. An effort level picked on a phone or on claude.ai/code began applying to sessions hosted in the terminal, in Claude Code Desktop or in VS Code, and the session published its effort level to those clients. Sessions started from Desktop or VS Code also kept phones and claude.ai/code updated as the permission mode changed, while model changes were reported to claude.ai/code.